**The Console session viewer for Claude Managed Agents**

The Console session viewer shows where a Claude Managed Agents session's time and money went. Anthropic's changelog entry of August 19, 2026 names three parts of it: a timeline minimap, a transcript grouped by model request, and an Inspector panel. The Inspector is the part that includes the session's cost along with event, tool, and thread detail.